While writing the configuration for a small design studio, a consultant connects Claude Desktop on 3P (third-party deployments) straight to Amazon Bedrock, with no custom base URL. She wonders which setting she must add so that tool definitions load only when needed.

On current versions she adds nothing. MCP tool search, which loads MCP tool schemas on demand, is on by default from Claude Desktop 1.49585.0 for these providers when no custom base URL is set:

- Claude API
- Google Cloud's Agent Platform (for Claude 4.5 and later models)
- Amazon Bedrock
- Amazon Bedrock Mantle

`toolSearchEnabled` isn't needed there, and these versions leave Claude Code's experimental beta features on for those providers. If some studio machines run an app version earlier than 1.49585.0, tool search is off by default on them, and `toolSearchEnabled` turns it on.